**Q: Half my team lives in Claude Code, but the others only use claude.ai or Cowork. I've been assuming I need to build a separate plugin for each place. Is that true?**

No separate build is needed. The plugin folder you create for Claude Code, meaning the directory with its components and its `plugin.json` manifest, also installs on claude.ai and in Cowork.

There is a catch: those surfaces load a different subset of components. Some plugin components are Claude Code-only, so part of your plugin may work for the Claude Code users and not load for teammates on claude.ai or in Cowork. Before you share the folder, compare each component you rely on against the component support table in Anthropic's plugin documentation, which lists what loads on each surface.